**The `container_upload` content block**

`container_upload` is a user content block on the Claude API that mounts a file uploaded through the Files API into the code execution tool's sandbox. The August 9, 2026 cost optimization cookbook sent it from the Python SDK along with the Files API beta header and the `code_execution_20260120` tool. `uploaded` is the result of `client.beta.files.upload`, and `MODEL` is your model ID.

```python
r = client.messages.create(
    model=MODEL,
    max_tokens=2048,
    extra_headers={"anthropic-beta": "files-api-2025-04-14"},
    tools=[{"type": "code_execution_20260120", "name": "code_execution"}],
    messages=[{
        "role": "user",
        "content": [
            {"type": "container_upload", "file_id": uploaded.id},
            {"type": "text", "text": question},
        ],
    }],
)
```